**What each section of `COMPACT_PROMPT` guards against**

Each section of `COMPACT_PROMPT`, Anthropic's example summarization prompt for Claude computer use agents (May 13, 2026), targets a specific failure mode. User Instructions prevents task drift. Task Template lets the agent keep iterating without re-deriving the workflow. Constraints and Rules stops it from violating rules it already knew. Actions Taken tracks past progress. Errors and Fixes prevents retrying failed approaches. Progress Tracking prevents restarts and skipped items. Current State and Next Step provide an unambiguous entry point to resume.